After a caller asks the Claude API for a link to hand to the person who will take an action, the answer comes back with three fields: `url` for the link, `expires_at` for the moment it stops working, and `type`. That last field never varies, since its value is always `user_profile_action_url`. Together the fields make up a `UserProfileActionURL` object, the return value of the Create Action URL endpoint.